Between two meetings, a procurement manager remembers that his team's negotiating stance on vendor liability is out of date. He knows what he wants changed but cannot recall what the setting is officially called.

He doesn't need the official name. The `/ai-governance-legal:customize` skill, part of the AI Governance plugin in Anthropic's anthropics/claude-for-legal repository, accepts either a section name or a description of the desired change. Its argument hint reads:

```
argument-hint: "[section name, or describe what you want to change]"
```

After the command he can type a section such as "Vendor AI governance" or describe the edit in his own words. The skill is intended for requests phrased like "change my [thing]", "update my profile", "edit my config", "tune my playbook" or "customize". Each of these points to adjusting the practice profile, the saved settings that the plugin works from.